A banker with a finished deck might ask "what am I missing before I send this out" or "is this client-ready". Narrower requests such as "check my numbers" or "reconcile figures across slides" belong to the same group, as does asking for a review, check, proof, QC (quality control) or final pass on a pitch or client materials. All of these are the intended triggers for ib-check-deck, the deck-checking skill in Anthropic's Pitch Agent plugin, published in the GitHub repository anthropics/financial-services.